**Microsoft 365 connector**

The Microsoft 365 connector brings a person's Microsoft 365 data, such as Outlook mail and OneDrive files, into a Claude chat. Like other connectors, it gives Claude access to tools and data. It does not put Claude into the Office apps. Anyone who wants Claude inside Word, Excel, PowerPoint, or Outlook needs a different product, Claude for M365.